**Running a program unsandboxed in Claude Code**

Running a program unsandboxed means letting it execute outside Claude Code's Bash sandbox, with the same access to files and hosts that the user has. It is the fix in three cases: `docker` commands fail; `gh`, `gcloud`, or `terraform` fails TLS verification on macOS; or `ssh`, `dig`, or a database client reports `Network is unreachable`, `Could not resolve host`, or `Operation not permitted`. Commands matching a pattern in `sandbox.excludedCommands` can run this way, and those patterns should stay narrow.